**`COMPOSE_FILE` with an egress file**

`COMPOSE_FILE` has to list every Compose file when a self-hosted Claude Managed Agents stack that uses extra files is upgraded on Docker Compose. The list includes the base `docker-compose.yml` and, where one exists, `docker-compose.override.yml`. For a stack that adds an egress file, the command is:

```bash
export COMPOSE_FILE=docker-compose.yml:docker-compose.egress.yml
```

A related variable, `COMPOSE_PROJECT_NAME`, is exported in the same terminal if the stack has a custom project name.